**Onboarding note: why nobody on the team can give you an API key**

New engineers often ask for an API key on day one. Our services use Claude Models on Google Cloud (Anthropic managed), which is the Claude API run by Anthropic and reached through our Google Cloud project, and it has no API keys. The Claude Console won't let anyone create one for the Anthropic organization that account setup produced. What travels with each request is a Google OAuth 2.0 access token with the `https://www.googleapis.com/auth/cloud-platform` scope, placed in an `Authorization: Bearer` header.

On your laptop, that token comes from Application Default Credentials (ADC). Sign in, then confirm that ADC can issue a token:

```bash
gcloud auth application-default login
gcloud auth application-default print-access-token
```

After that, the Python client needs no credential argument, provided the project and workspace settings are in your environment:

```python
from anthropic import AnthropicGoogleCloud

client = AnthropicGoogleCloud()
```

If you worked with the Claude API before, your shell may still export `ANTHROPIC_API_KEY`, `ANTHROPIC_AUTH_TOKEN` or `ANTHROPIC_BASE_URL`. This SDK client disregards all three, so editing them won't change who you authenticate as or where requests go. The `ant` CLI also declines to route requests for this offering to `ANTHROPIC_BASE_URL` or `--base-url`.

A working token isn't the same as permission. Should your first call come back with HTTP 403, Google Cloud has found that you lack the IAM permission that the request needs. Permissions are granted through IAM roles, so ask for the role that covers the request.